Ratification, re-meeting, written consent or another route may be the remedy for a board meeting held without quorum, and which one fits turns on the state of incorporation and the nature of the action taken. For that reason the question goes to outside counsel. Drafting halts with a flag beforehand, and no minutes are produced that would suggest the meeting was valid. This is how the board-minutes skill of Anthropic's corporate-legal plugin instructs Claude to treat a missing quorum.